# Code review: a bearer credential for a Claude Tag Bundle

A teammate submitted this Python code, which uses the Claude Tag API (beta, Claude Enterprise organizations only) to let Claude call a billing service from Slack. The service expects an `Authorization` header with the `Bearer` scheme.

```python
import os
import anthropic

client = anthropic.Anthropic()
secret = os.environ["BILLING_API_KEY"]

credential = client.beta.organization.claude_tag.bundles.credentials.create(
    "capp_011CZkZjLP1cWxj5EtMmdgbq",
    display_name="Billing API",
    allowed_hosts=["billing.example.com"],
    auth={
        "type": "bearer",
        "headers": [{"name": "Authorization", "value": secret}],
    },
)
```

**The type is right.** An API key sent in an HTTP header calls for `bearer`. A username and password would need `basic`, a Google Cloud service account key file would need `gcp_service_account_key`, and a private key for the OAuth 2.0 JSON Web Token (JWT) bearer flow would need `oauth2_jwt_bearer`.

**The header value is incomplete.** The `value` has to be the header's entire value, scheme included. The variable holds only the key, so the line should read:

```python
"headers": [{"name": "Authorization", "value": f"Bearer {secret}"}],
```

**The reach is wide.** The request has the expected parts: a name, the hosts, and the `auth` object with the secret (spelled `Auth` in C# and Go). It sends no path prefixes, so the credential applies to every path on `billing.example.com`. Claude can also use it with every HTTP method. Send path prefixes if Claude needs only part of the service.

**The key's own permissions need a check.** Whoever can work with Claude where this Bundle is attached can have Claude use the credential. If `BILLING_API_KEY` grants more than Claude's work requires, replace it with a key that has only the needed access.